Because PingFederate differs so much from one version and deployment to another, the steps for connecting it to Claude describe a general approach and not an exact procedure. An admin who needs advice specific to PingFederate, or who hits a problem with Ping single sign-on, should gather the details of the Ping environment and contact Claude's Support team.